**Q: I have a prompt with placeholders but no real inputs to try it on. Can Claude invent test inputs for me?**

Yes. The Claude Cookbook notebook "Generate synthetic test data for your prompt template" (published August 16, 2024) does this in Python with the Claude API. Its function `format_prompt_template_for_synth_evals(prompt_template, examples=None)` takes your template and embeds it in a meta-prompt, meaning a prompt about your prompt. That meta-prompt asks Claude to construct one test case, with a full, complete value for every variable. Variables are the double-bracketed placeholders in your template, such as `{{QUESTION}}`.

```python
meta_prompt = format_prompt_template_for_synth_evals(prompt_template)
```

The function only returns the prepared prompt string. A separate notebook helper, `get_test_data`, sends it to Claude.